`chat_cowork_unified` is a value of the `product` dimension on the Claude API's beta endpoint `GET /v1/organizations/analytics/usage`. It stands for Chat and Cowork unified, which is Cowork's features inside claude.ai chat. For a member who has it turned on, chat and Cowork usage is reported under `chat_cowork_unified` instead of `chat` or `cowork`. The value is accepted as a filter only where Chat and Cowork unified is available.